Where does the screen size go now? A developer porting a hotel front-desk agent to the current computer use toolset has always told Claude the display's dimensions in the tool definition:

```json
{
  "type": "computer_20251124",
  "name": "computer",
  "display_width_px": 1024,
  "display_height_px": 768,
  "display_number": 1
}
```

The size goes nowhere, because the `computer_toolset_20260801` toolset takes no display dimensions. Migration means setting `type` to `computer_toolset_20260801` and deleting five fields: `name`, `display_width_px`, `display_height_px`, `display_number` and `enable_zoom`. Leaving one in is not harmless, since the toolset rejects each of them. The minimal entry, sent with no beta header, is:

```json
{"type": "computer_toolset_20260801"}
```

That single entry gives Claude 17 member tools, such as `screenshot`, `left_click` and `type`. Claude returns coordinates in the pixel space of the full-display screenshots it receives. The bare entry also leaves `zoom` enabled.